Before a sprint begins, the lead developer of a veterinary appointment app sketches a feature that turns phone messages into booking notes. The company will use Claude Models on Google Cloud (Anthropic managed). Her sketch assumes that every Claude capability she has read about will be there.

That assumption needs testing first, because some features are unsupported on Claude Models on Google Cloud (Anthropic managed). She writes down the features that her design relies on and compares them with the published list of unsupported ones, then adjusts the design where they overlap.

For the connection itself, the SDK client is `AnthropicGoogleCloud`, documented per language together with its credentials and settings. The client details and the unsupported features are at `https://platform.claude.com/docs/en/build-with-claude/claude-models-on-google-cloud/anthropic-managed.md`.